Sales teams that want to find, summarize and update their CRM (customer relationship management) data without switching between tools can do that work inside Claude when their records are kept in Salesflare. The link between the two comes from the Salesflare plugin, which appears in the Claude marketplace and connects Claude to the user's own Salesflare CRM.